# Code review: committing Claude Code configuration

A pull request titled "Share our Claude Code setup" adds these files:

```
CLAUDE.md
.claude/.mcp.json
.claude/.worktreeinclude
.claude/settings.json
.claude/settings.local.json
```

**`CLAUDE.md` and `.claude/settings.json`: approved.** Both are meant to be committed, and both are in the right place.

**`.claude/.mcp.json`: move it.** Claude Code keeps most project-scope files under `.claude/`, but `.mcp.json`, `.worktreeinclude` and `CLAUDE.md` are the exceptions that go at the repository root. Committing `.mcp.json` is correct, since it is the project-only file that connects external tools through MCP (Model Context Protocol) servers shared by the team. One of the servers listed in it is the author's own, though. A personal MCP server belongs in `~/.claude.json`, which is global and never part of a commit.

**`.claude/.worktreeinclude`: move it as well.** This project-only file names gitignored files that Claude Code should copy into new git worktrees. A worktree is a fresh checkout, so an untracked file such as `.env` is absent unless it is listed. The file uses `.gitignore` syntax, and a file is copied only if it matches a pattern and is also gitignored. Commit it at the root.

**`.claude/settings.local.json`: remove it from the commit.** It exists to hold one person's overrides for this project outside git. Claude Code gitignores it when Claude Code itself saves a setting to it. Anything the team needs should move into `.claude/settings.json`.

The corrected change:

```
CLAUDE.md
.mcp.json
.worktreeinclude
.claude/settings.json
```